Dana maintains a small Node web app for a bakery's online orders. She inherited it from a contractor and has no idea whether any of the dozens of packages it depends on have published security holes.

Patchstack, a plugin in the Claude marketplace, addresses that question. Its listing is at claude.com/marketplace/plugins/patchstack, where an "Add to Claude" link appears. According to the listing, the plugin connects a JS/Node project to Patchstack and does three things. It checks the project's packages for known vulnerabilities, it adds runtime protection, and it gives one link for connecting a Patchstack account.

The package check answers Dana's immediate worry about her dependencies. Because the plugin is described as being for JS/Node projects, her Node app is the kind of project it covers.